Critical is one of three severity levels, alongside Warning and Info, in the audit-xls spreadsheet-auditing skill from Anthropic's anthropics/financial-services repository (earnings-reviewer agent plugin). The skill defines a Critical finding as wrong output. Its examples are a balance sheet that doesn't balance, a formula that is broken, and cash that doesn't tie.